# Members of the browser toolset in the Claude API

The beta Messages endpoint of the Claude API (POST `/v1/messages`) has a browser toolset with the type `browser_toolset_20260801`. A toolset is a single `tools[]` entry, carrying no `name`, that declares a whole family of tools. The individual parts of the family are called members.

Members are adjusted through `configs`, an optional object that holds overrides keyed by member name. The object is sparse, so it lists only the members that need a change. Every key is optional and nullable, and a member whose key is missing runs with its defaults. Leaving `configs` out, setting it to null and passing `{}` all mean the same thing.

The member names that `configs` accepts can be studied in four groups.

| Group | Member keys |
|---|---|
| Mouse actions | `left_click`, `left_click_drag`, `left_mouse_down`, `left_mouse_up`, `middle_click`, `right_click`, `double_click`, `triple_click`, `mouse_move`, `hover` |
| Navigation and tabs | `navigate`, `new_tab`, `list_tabs`, `switch_tab`, `close_tab` |
| Reading and inspection | `read_page`, `read_console`, `read_network`, `get_page_text`, `find`, `screenshot`, `zoom` |
| Scrolling, input and the rest | `scroll`, `scroll_to`, `wait`, `key`, `hold_key`, `type`, `form_input`, `file_upload`, `javascript_exec` |

These groups are only a memory aid. Inside `configs` the keys sit side by side at one level, each with its own config type, such as `BetaBrowserNavigateConfig` for `navigate` and `BetaBrowserZoomConfig` for `zoom`.

The smallest declaration overrides nothing:

```json
{"type": "browser_toolset_20260801"}
```

One key deserves care. The `type` at the top of the entry identifies the toolset version, while `type` inside `configs` is the override slot for the member named `type`. When a member is disabled via `configs`, it is removed from the schema of the tool that the model is served.